Usage on Anthropic-managed tiers and usage on self-managed tiers are both counted in the requests and tokens that Claude for Government reports on the tenant admin portal's **Analytics** page (in beta). The spend figure is narrower. It reflects self-managed tier usage alone, it doesn't apply any discount in the agreement, and it shouldn't be read as the invoice. The page calls this figure **Estimated spend**.